**Q: Which owner and mode should the token file have on a Docker Compose MCP tunnel host (Claude Enterprise), and how do I check that the write worked?**

A: The connect token lives in `data/connect-token`, with mode `0400` and owner and group `65532`. Run this from the deployment directory:

```bash
(
  sudo -v && printf 'Connect token: ' && read -rs TOKEN; echo
  [ -n "$TOKEN" ] && printf %s "$TOKEN" |
    sudo install -m 0400 -o 65532 -g 65532 /dev/stdin data/connect-token &&
    sudo ls -l data/connect-token
)
```

A successful write lists the file with the current time and a size above zero. Be careful before running it: the command replaces the stored token. Make sure first that your secrets manager holds the old token, and keep it there until it's revoked.